**`CLAUDE_CODE_USE_BEDROCK` together with `CLAUDE_CODE_USE_MANTLE`**

Setting both variables lets one Claude Code session call the Amazon Bedrock Invoke API and Mantle, the Bedrock endpoint with the native Anthropic API shape. This applies to connections without a gateway. Model IDs in the Mantle format (prefixed with `anthropic.`, no version suffix) are routed to Mantle, and every other ID goes to the Invoke API. The combination is useful because Mantle may not offer every model a user relies on.

```bash
export CLAUDE_CODE_USE_BEDROCK=1
export CLAUDE_CODE_USE_MANTLE=1
```